**Q: Claude Enterprise members and groups, from code. How?**

Through User management, which is how a program manages a Claude Enterprise organization's members and groups. It uses the Admin API, so that is the API your program calls.

Each member has one Claude Enterprise organization role, such as primary owner, organization owner or user. Groups connect members to custom roles, and they belong to the parent organization, the one that holds a company's linked organizations.

Your program needs a credential before any of this works. An Enterprise Admin API key manages the organization through the APIs its scopes cover, so the key's scopes have to cover the API you plan to use.